**Decision Guide: Which CLAUDE.md File Should Hold a Note in Claude Code?**

CLAUDE.md is the file where Claude Code keeps what it knows about a project. Whatever is written there is loaded as context in every future conversation without any action from you. You can have several CLAUDE.md files, each with a different scope, so the first decision for any new note is who it should apply to.

| Who needs the note? | Scope | What the scope means |
|---|---|---|
| Everyone working on this project | Project | Shared between all engineers on the project |
| Only you, as a personal note | Local | Your own notes, not checked into git |
| You, in every project you work on | User | Used across all of your projects |

A few cases show the choice. A naming convention that the whole team has agreed on belongs in the Project file, since that is the one colleagues share. A private reminder about work you have in progress fits the Local file, which stays out of git. A preference that you carry from one codebase to another goes in the User file.

The second decision is how to record the note, and Claude Code offers two ways.

**Ask Claude to write it.** This suits a short rule that comes up in the middle of a conversation:

```
Add "Always use descriptive variable names" to CLAUDE.md
```

**Edit it yourself.** Run the `/memory` command, which opens your CLAUDE.md files for editing:

```
/memory
```

Direct editing is the natural pick when you want to read what is already recorded or control the exact wording.